Each December, a board-game publisher assembles a retrospective from the year's Claude design chats and uploaded rule drafts. The script fetches everything in one pass, and this year much of the spring material is missing.

Chat and file content in the Compliance API (Claude Enterprise data only) lasts as long as the organization's claude.ai retention policy, unless a user deletes it sooner. The API can return neither content that retention has removed nor content that has been deleted, so two habits cover the two causes:

- When content is needed for longer than the policy keeps it, such as an eDiscovery horizon that exceeds the policy, export chat and file content before the window expires.
- When content must survive deletion, as under a legal hold, archive chat, file, artifact and remote session content as it is ingested.

The publisher should move from one yearly fetch to archiving on ingestion.